"5-hour limit resets [time] - continuing with usage credits." is the version of Claude's usage limit error shown to paid users who have usage credits enabled in Usage settings. It takes the place of the standard message, "5-hour limit reached - resets [time]," when such a user hits the plan's limit for a five-hour session. Only members with access to usage credits will see it.